API version `2023-06-01` of Anthropic's Admin API returns `workspace_id` as `null` for two different kinds of API key: one in the Default Workspace and one that covers all workspaces. That field alone can't separate them. Version `2026-10-21` resolves this with `scope`, where a Default Workspace key shows its real ID in `scope.workspace_id` and an all-workspaces key shows `scope: {"type": "organization"}` without a `workspace_id`.